**Two things keep growing in the agent we've built on the Claude API: the number of tools and the pile of how-to instructions. Is there one fix for both, or should we accept a huge fixed prompt?**

You don't need to accept it. There are two patterns, one for each kind of growth, and they share a principle: keep the fixed context small and load detail on demand.

- **Tool search** handles tool schemas. Claude searches the tool set and loads only the relevant definitions.
- **Skills** handle task-specific instructions. Each skill is a folder with a `SKILL.md`. Its description is in context by default, and Claude reads the full file when the task calls for it.

Since your tools and your instructions are both expanding, match tool search to the first and Skills to the second.